**What Terraform can read about each deployment**

For every Claude Managed Agents deployment it lists, the Anthropic Terraform provider reports identity (`id`, `name`, `description`, `metadata`), timestamps (`created_at`, `updated_at`, `archived_at`) and state (`status`, `paused_reason`). It also reports what runs, where and when (`agent`, `environment_id`, `schedule`) and what applies to sessions (`async_tools`, `budget`, `initial_events`, `resources`, `vault_ids`). All of these are read-only attributes of each entry in `items` on the `anthropic_beta_deployments` data source.

```hcl
data "anthropic_beta_deployments" "all" {}

output "name_by_id" {
  value = { for d in data.anthropic_beta_deployments.all.items : d.id => d.name }
}
```